# How Hostinger Horizons Divides Work Between Claude and Existing Infrastructure

Hostinger Horizons is a website and app builder from the web services company Hostinger. Its architecture, as described in Anthropic's customer case study, was not a whole new build. It is a hybrid that joins Claude's code generation capabilities to infrastructure Hostinger already operated. The case study refers to Claude family models and names no specific version.

Claude sits at the core of the product. It interprets a user's description and generates a website from a single API call, and that output includes the codebase, the layouts, professional copy and an SEO (search engine optimization) structure. Put as a division of labor, Claude is responsible for two things: interpreting the prompt and generating the code for ready-to-launch website components.

Hostinger's platform supplies the related services, such as hosting, domains and professional email. The connection that the case study treats as most critical is the one to Hostinger's e-commerce engine, which the company built internally. That engine runs backend functions such as inventory, order management and secure payments. According to the case study, integrating Claude with it made Horizons the first AI-powered coding tool with integrated online store functionality.

Dainius Kavoliunas, Head of Product for Hostinger Horizons, led the project and described the implementation as straightforward. "Integrating Claude family models was a breeze," he said. "The API documentation made it simple, clear and fast to get started."